"If it connects on my own Mac, does that mean my mail never leaves the laptop?" Dana, a wedding photographer, asked this while reading about hooking her mail app up to Claude.

The Airmail listing in the Claude marketplace makes two separate statements on the point. The first concerns the bridge, meaning the link between Claude and the Airmail email client for macOS: "The bridge connects locally to Airmail on your Mac." The second concerns what happens to the content afterward: "Data retrieved by AI tools is processed by your chosen AI provider."

So Dana's assumption does not follow. The local part is the connection to Airmail. Once a tool retrieves something, such as a message from a couple or an event on her calendar, that data is processed by whichever AI provider she has chosen. Both statements are the listing's own description of Airmail MCP.